**Q: My `anthropic_federation_issuer` now shows a value in `jwks_polling_disabled_at`. What happened, and how do I undo it?**

That read-only attribute in the Anthropic Terraform provider means Anthropic's JWKS poller, which fetches the identity provider's signing keys (its JSON Web Key Set), has paused polling for this issuer after repeated fetch failures.

Fix the upstream JWKS endpoint first. Then re-enable polling by sending `jwks_polling_disabled: false` through the issuer update endpoint (POST). One restriction applies to who can send it: an OAuth caller cannot do so when the issuer backs a rule with any scope other than `workspace:developer` or `workspace:inference`. In that case, use a Console session.